**Q: Syntax check: raw POST to an arbitrary path through the Anthropic PHP client, with query, headers and body?**

Use the client's `request` method with named arguments:

```php
$client = new Client();

$response = $client->request(
    method: 'post',
    path: '/undocumented/endpoint',
    query: ['dog' => 'woof'],
    headers: ['useful-header' => 'interesting-value'],
    body: ['hello' => 'world']
);
```

The `method` argument holds the HTTP verb and `path` holds the endpoint path, while `query`, `headers` and `body` are associative arrays in this call. Swap the placeholder path and values for your own. The Anthropic PHP SDK provides `$client->request` for undocumented endpoints, and a call made through it still benefits from authentication, retries and the client's other features.